**Claude sent a memory request. How do I answer it?**

*With the memory tool on the Claude API, I get back a block asking to view a file, and then nothing happens. What am I supposed to send?*

That `tool_use` block is a request for your application to act. Run the operation against storage you control, then send the outcome back in a `tool_result` block. Its `tool_use_id` carries the same value as the `id` of Claude's request. Given this call:

```json
{
  "type": "tool_use",
  "id": "toolu_01D5E6F7G8H9I0J1K2L3M4N5",
  "name": "memory",
  "input": {
    "command": "view",
    "path": "/memories/customer_service_guidelines.xml"
  }
}
```

your reply looks like this:

```json
{
  "type": "tool_result",
  "tool_use_id": "toolu_01D5E6F7G8H9I0J1K2L3M4N5",
  "content": "Here's the content of /memories/customer_service_guidelines.xml with line numbers:\n     1\t<guidelines>\n..."
}
```

Every memory operation follows this pattern, since the tool is client-side.